**It's one codebase and one product, all on Claude. Why would it need more than one eval?**

One product is rarely one task. A single Claude app can easily contain ten things worth evaluating: a classifier in one place, a summarizer in another, an agent loop somewhere else. Each of them needs its own inputs and its own grading. The examples that test the classifier are not the examples that test the agent loop, and the method that scores a summary does not score a label.

So the features are evaluated separately, one flow per eval. Pick the one you need a number for first, build its input set, runner and grader, and treat the others as evals of their own.